Sending a scan's model requests to Google Cloud requires `id-token: write` and a `google-github-actions/auth@v2` sign-in step conditioned to skip external branches. That step reads two variables: the provider's full resource name from `GCP_WORKLOAD_IDENTITY_PROVIDER` and the service account's email from `GCP_SERVICE_ACCOUNT`. The scan step that follows selects Google Cloud, the project, the `global` region, Claude Sonnet 5 and Claude Opus 4.8:

```yaml
        with:
          use_vertex: "true"
          vertex_project_id: your-project-id
          vertex_region: global
          default_sonnet_model: claude-sonnet-5
          default_opus_model: claude-opus-4-8
```

These inputs come from the Google Cloud sample for `anthropics/claude-plugins-official/plugins/claude-security`, the Claude Security Plugin's GitHub Action.